Your Anthropic account team is the contact if you want to turn on risk detection for your agents from a console on your own server but don't have access yet. People whose Claude Console organization was already given access sign in at https://platform.claude.com and switch to that organization instead. What you ask the account team for is access to self-hosted Claude Managed Agents.